A roster entry in Claude Managed Agents multiagent sessions (beta) names an agent that the coordinator is able to spawn, and it is not used up by one spawn. The coordinator can start that same agent many times, each copy in its own child thread. What bounds the number of copies is the session limit of 25 child threads, which counts idle threads too. A document extractor listed once can therefore be spawned separately for several input files.